**What an application builds so that Claude can edit files**

Letting Claude work hands-on with files calls for four pieces of code on the developer's side. The base layer is a set of helpers that read, write and modify files. Above it, a function looks at the command in each tool call and picks the matching operation. Validation and security checks are added next. Last comes the logic that pulls tool calls out of Messages API responses and acts on them. Built in that order, these pieces implement the Claude API's text editor tool.